**How to delete Claude Tag data, from the widest control to the narrowest**

Claude Tag, the Claude app for Slack, has five controls that delete the data Anthropic stores for it. The first, second and fourth start from the **Channels** tab under **Claude's access** at `claude.ai/admin-settings/claude-tag`.

1. **A whole workspace.** Select the **Slack** row to open the **Slack** page, then disconnect the workspace or Enterprise Grid under **Connected workspaces**. Uninstalling the app from the workspace in Slack also deletes the workspace's data, except that on Enterprise Grid an uninstall doesn't always do so.
2. **One channel.** Open the channel and select **Remove this scope** in the page's **⋯** menu, if the menu lists it. A scope is a workspace's or channel's set of instructions and access, and removing a channel's scope deletes the data recorded for that channel so far.
3. **Inactive sessions.** Set a retention policy, where your organization has that setting.
4. **A memory file.** Memory is the notes Claude saves. Open the workspace's page, or a channel's page when that channel has memory of its own, choose **View memory files** from the **⋯** menu if it is listed, pick a file, and select **Delete**. This step requires the Owner role. Telling Claude in the channel to forget an entry also works. Earlier versions of the memory remain stored until the scope's data is deleted.
5. **A routine.** For one of these scheduled or run-once tasks, an Owner uses the **Scheduled work** tab to delete a channel's routine. Asking Claude in the channel or direct message where the routine was set up deletes it too.